A communications manager at an investment firm is wary of AI tools. The ones she has tried flatten careful wording, and her job depends on getting tone exactly right. She asks whether any financial company found a tool that handled subtlety.

Anthropic's case study on IG Group, which uses Claude for Work, says that what set Claude apart in IG Group's evaluation of AI providers was its understanding of nuance and context. The case study calls this valuable for a global financial services organization where precise communication is essential. Olga Pirog, who leads IG Group's Data and AI transformation team, said Claude's natural communication style won over colleagues. In her account, Claude does more than supply information: it "challenges your thinking, identifies overlooked areas, and offers valuable suggestions."